A regime test is the job done by the entry cell in the model × effort walk, an eval-driven search over pairings of Claude model tier and effort level. The entry cell is the highest cost-plausible new-generation tier at low effort, and running it costs one bounded probe. Replayed on two measured migrations, it passed on the ordinary-workload eval and failed the quality floor (the pre-registered minimum score) on the frontier-hard eval. The regime it reveals decides whether upgrading the model acts as a cost lever or a quality lever.